A developer on a game studio's tools team has been copying bug reports into his terminal by hand and pasting Claude's answers back out. He wants the traffic to flow both ways without him.

A two-way Claude Code channel does this. A channel is an MCP server that pushes events into a session. The feature is in research preview, and Team and Enterprise organizations have to enable it explicitly. With the TypeScript `@modelcontextprotocol/sdk` package, he constructs the server like this:

```ts
const mcp = new Server(
  { name: 'webhook', version: '0.0.1' },
  {
    capabilities: {
      experimental: { 'claude/channel': {} },
      tools: {},
    },
    instructions: 'Messages arrive as <channel source="webhook" chat_id="...">. Reply with the reply tool, passing the chat_id from the tag.',
  },
)

// register the tool handlers here

await mcp.connect(new StdioServerTransport())
```

The `claude/channel` capability makes Claude Code register a notification listener, `tools: {}` enables tool discovery, and `instructions` tells Claude how to reply. The tool handlers are registered before the `connect` call.